The Botanical Garden theme, part of the theme-factory skill in Anthropic's anthropics/skills repository, uses a palette of four colors, each given as a hex code with a short description:

- Fern Green, `#4a7c59`, is a rich natural green.
- Marigold, `#f9a620`, is a bright floral accent.
- Terracotta, `#b7472a`, is an earthy warm tone.
- Cream, `#f5f3ed`, is meant for soft neutral backgrounds.